`server/discover` is a method that every Model Context Protocol (MCP) server must implement in protocol version `2026-07-28`. One request returns the server's identity, its capabilities and the protocol versions that it supports. The obligation falls on servers only: clients may call the method or skip it. Since each MCP request carries the same `_meta` fields, including the protocol version and the client's capabilities, a client is free to send any request directly and handle a version error if the server returns one.